**Image input in the Claude Messages API**

Image input is the vision capability that lets Claude read pictures together with text in a single Messages API request. Two choices define every image that a developer sends. The first is the source type, meaning the way the image reaches the API: `base64`, `url` or `file`. The second is the media type, meaning the format of the picture, which has to be `image/jpeg`, `image/png`, `image/gif` or `image/webp`. The `file` option references an image uploaded through the Files API.